Code that adds a late system instruction does not carry over unchanged between Claude products. A developer working with raw requests controls position directly: the instruction takes hold at the spot in `messages` where a `role` `"system"` message is appended, which is the Messages API approach on supported models. A developer running an agent session finds the agent's `system` field locked until the session is over, and instead sends an event that governs the current turn and every turn afterward. In Claude Managed Agents that event is named `system.message`.